This error from the Claude Code self-hosted runner, the process that executes sessions for a self-hosted environment (public beta on Team and Enterprise plans), signals a user mismatch:

```
error: Failed to read environment secret file <path> (EACCES: permission denied, open '<path>')
```

The secret file is readable only by the user who created it, and the runner is running as someone else, so it exits. To fix it, create the directory and the secret file as the runner's user, in a directory that user can write to in place of `/etc/claude`. Pass that same path to `--environment-secret-file`. Any path the runner process can read is acceptable.